**Session share and plugin preference activity types**

`session_share_created`, `session_share_accessed` and `session_share_revoked` are Claude Compliance API activity types meaning that a session share was created, accessed or revoked. `plugin_installation_preference_updated` is another type in the same feed, and it records that an organization admin changed the installation preference for a plugin. Any of these can be passed in `activity_types[]` to `GET /v1/compliance/activities`.

```
GET /v1/compliance/activities?activity_types[]=session_share_accessed
```